# Decision guide: who should fix a Claude Desktop problem on Claude for Government?

Match the symptom to its owner before changing anything on the device.

**Send it to whoever maintains the managed profile when:**

- `main.log` or the diagnostic report says "Managed configuration is invalid; local settings are disabled until it is fixed". Claude Desktop found a profile but couldn't read any value in it. Correct what the diagnostic report lists as unparsed, then redeploy.
- Sign-in fails the moment the user chooses **Sign in with your organization**, and `main.log` says an address "must be same-origin" as the configured host. The screen can read **This server isn't set up for sign-in**. The `bootstrapUrl` key, which locates Claude for Government, points at an alias the agency operates. Replace it with the host provided to the agency, exactly as provided, redeploy, then fully quit and reopen the app.

**Send it to an organization owner when** the user is signed in but the model picker is empty, or a **Configuration can't be used** or **Your organization's settings can't be used** banner reports under **Details** or **Copy report for IT** that the provider returned no usable models. The device's configuration is fine. The user has no seat tier, or none of the tier's models is available in Claude for Government. The owner checks the Users page for the tier and the Seat tiers page for its models.

**Send it to the identity team when** the browser shows Microsoft's "You cannot access this right now", possibly in only one browser. A Microsoft Entra ID Conditional Access policy (limiting browsers, devices, or locations, for example) refused the sign-in before it reached Claude for Government, so app and portal changes won't help. The team finds the failure in the identity provider's sign-in logs and adjusts the policy, or the user switches to an allowed browser or device. Claude Desktop uses the default browser for sign-in.